**Permission modes other than auto in Code Mode**

Permission modes other than auto mode apply per tool call in Code Mode, the experimental Claude Code feature in which Claude writes JavaScript that makes several tool calls in one step. You're prompted for each tool call in the code that would prompt you in that mode. Auto mode works differently: there, a classifier reviews each piece of code before it runs instead of reviewing every call.